**What happens to a reply that runs out of tokens mid-loop?**

It is reported and dropped. Anthropic's Python example of an async tool loop requests `claude-opus-5-6` through the Messages API with `max_tokens=1024`. When a reply stops for that limit, the program writes `Claude stopped early: max_tokens`, leaves the loop, and does not append the reply to the `messages` history. Every reason other than a tool call or a finished turn gets the same treatment, with its own name in the printed line. The deciding field is `stop_reason`, and the loop goes on only for `tool_use` or `end_turn`.